A complete UGC (user-generated content) ad with captions from a single command was a future goal in the QuickDesign skill's auto-subtitle reference, kept in the anthropics/claude-plugins-community repository. The feature was planned and had not shipped when that reference was written; the documented default flow was to generate a clean video and then run `quickdesign video subtitle` on it. Under the plan, `quickdesign video generate` would start captioning by itself once the segments were concatenated into the final video. Users could opt out with `--no-auto-subtitle`, and the flag for the chained step was named `--auto-subtitle <style>`.